**A retry loop that keeps getting nothing**

A warehouse inventory agent with several `tools` runs on a Claude API message thread. Threshold compaction (beta, the `compact_20260112` edit) is meant to summarize its history at a token trigger. When the `compaction` block came back with `content` set to `null`, the developer wrote a loop that resends the request until a summary appears. Some runs fail attempt after attempt.

Each resend makes another summary call, and that call might fail again, for example when the request has `tools`. A retry is a legitimate option with no guarantee behind it.

Read `stop_reason` before choosing. A value of `"refusal"` means safeguards blocked the summary, and the same request might be refused again. In that case, prefer writing your own summary or sending the full conversation without `thread`. If an async tool call is still running, skip the self-written summary and send without `thread`.